**Q: We're considering an LLM judge for our own coding agent. How much did Spotify's help, and is it still part of Honk?**

It helped a great deal early on, and it has since been removed. Honk is Spotify's tool for automated code changes, and its judge was an LLM that checked whether output was as intended. Niklas Gustavsson, Spotify's Chief Architect and VP of Engineering, said the judge was very important in the first iterations, taking the success rate on pull requests from roughly 20–30% to 80%. He gave those numbers from memory.

Spotify later eliminated the judge from Honk. Gustavsson said the agent and the models, going back to Claude 3 or 4, got good enough that it was no longer needed: both the models and the agent harness caught up.